**Eksplane for AWS: what the plugin contains**

Eksplane is a plugin in the Claude marketplace, where its listing describes it as "Eksplane for AWS". The plugin concerns the Eksplane AWS/EKS platform (EKS is Amazon's Elastic Kubernetes Service). According to the listing, its skills let a person try the whole platform without an AWS account and practise on it, set it up, add environments, onboard applications, deploy and review plans.

The plugin has two kinds of component. One is an MCP (Model Context Protocol) server named Eksplane, which connects to eksplane.xyz and is read-only. Six kinds of help come from this server: trial guidance, information on what is proven, docs, example config, config checks and plan review.

The other component is a set of six skills, each covering one type of task. Their names are `add-environment`, `deploy`, `onboard-app`, `review-plan`, `setup` and `try-it`.

Of the six, `try-it` is the one behind the offer to use the platform with no AWS account. It runs the entire platform, together with a sample shop, on a single Linux machine or in a GitHub Codespace, and the person then practises on that installation. The listing intends it for people who want to try, demo, evaluate or sandbox Eksplane. Trial use is therefore covered on both sides of the plugin: a skill runs the platform, and the read-only server supplies trial guidance.